**Q: In Claude Science, what should I use to look up a gene, and what if I need to match IDs between different databases?**

Those are two separate skills in the genes, variants, and annotation group of Anthropic's Claude Science. Skills are pre-built Python tools that, if enabled, let Claude query scientific databases.

For the lookup, `gene-database` draws on NCBI Gene / Datasets. It finds a gene by symbol or ID and covers RefSeqs, GO terms, genomic location, associated phenotypes, and batch retrieval.

For identifier matching, `biothings-database` draws on BioThings.io, specifically MyGene, MyVariant, MyChem, and MyDisease. It resolves identifiers across databases, and it can pull aggregated annotation for a gene, variant, compound, or disease in one call.